The `organizationInstructions` key of Claude Desktop on third-party (3P) deployments, which appends text to Claude's system prompt, has a hard limit of 3,000 characters. A longer value is not shortened: the app ignores it and reports a configuration error. Line breaks depend on how the value is delivered. The Group Policy (ADMX) and Intune text box holds a single line, while JSON, `.mobileconfig` and `.reg` files keep line breaks.